Deciding where to create the key that will protect your data at Anthropic means picking among three services: Azure Key Vault, AWS KMS, or Google Cloud KMS. Keep cost in mind as you choose, since the provider might charge for the key. Whichever service you pick becomes the home of your key for customer-managed encryption keys (CMEK), in which that key wraps the data keys that encrypt what Anthropic stores for you.